**Was the new Fable model limited to the Claude API?**

No. Developers on Microsoft's cloud could use it through Claude in Microsoft Foundry, and those on Google's cloud through Claude Models on Google Cloud (Google managed). Amazon customers had two routes: Claude Platform on AWS and Claude in Amazon Bedrock. Counting the Claude API itself, that made five places where Claude Fable 5.1, model ID `claude-fable-5-1`, was available at its September 1, 2026 launch.